Thomson Reuters is a global content and technology company serving professionals in legal, tax, accounting, compliance, government and media. In Anthropic's July 10, 2024 announcement, the company said it had already seen positive results with Claude 3 Haiku. Joel Hron, its Head of AI and Labs, anticipated that fine-tuning the model in Amazon Bedrock around the company's industry expertise would bring measurable improvements and high-quality results at even faster speeds.